# Choosing among the text editor commands: a guide by task

Every file operation that Claude requests through its text editor tool on the Claude API is one of four commands: `view`, `str_replace`, `create` or `insert`. The request reaches your application as a `tool_use` content block whose `name` is `str_replace_based_edit_tool`. Its `input` object holds `command`, `path` and the parameters of that command. The tool is client-side, so your code performs the operation.

| The job | Command | Fields besides `command` and `path` |
|---|---|---|
| Read a file or list a folder | `view` | `view_range` (optional, files only) |
| Change text that already exists | `str_replace` | `old_str`, `new_str` |
| Write a new file | `create` | `file_text` |
| Add text at a line position | `insert` | `insert_line`, `insert_text` |

**Looking around.** None of the four commands is dedicated to listing folders. `{"command": "view", "path": "src/"}` asks for a directory listing, and `{"command": "view", "path": "primes.py"}` asks for a file's contents.

**Correcting a line.** `str_replace` suits precise edits. It swaps the string in `old_str` for the string in `new_str`, and `old_str` has to be an exact match for the file's text, whitespace and indentation included.

**Adding a README or a test module.** `create` fits when the content belongs in a new file. Here `path` says where the file should be made, and `file_text` carries what goes in it.

**Adding lines to an existing file.** `insert` places `insert_text` after the line numbered `insert_line`. A value of 0 puts the text at the beginning of the file, which is where a Python module docstring goes.